**How many writing samples does Claude need before it sounds like our brand? I figured I'd have to upload our whole archive.**

The whole archive isn't necessary. Upload 2-3 pieces to Claude.ai that represent your style. Claude learns the voice from those examples, mirrors their tone, structure and phrasing patterns, and applies the voice consistently.

Past emails that performed well make suitable samples. You can attach them and ask Claude to check a draft against them:

```
I'm uploading three emails from last quarter that performed well.
Compare my draft to these and revise to match our actual voice.
```